**Q: Anthropic limited our organization to billing customers. We can still run Message Batches if we pick up the cost ourselves, can't we?**

No. Under Linked billing, where a customer's Claude organization pays for the requests your app sends, three features can't bill a customer: Message Batches, Claude Managed Agents and billable code execution. Ordinarily your organization pays for them. An organization that Anthropic has limited to billing customers can't use these features at all. Check whether your product depends on any of the three before you move customers off their own Claude API keys. Linked billing is part of Claude Platform OAuth, a Beta Service whose behavior can change and that might not suit production use.